**Q: New to this. If I want my vault's MCP OAuth credential to refresh its token, what do I have to fill in, and what can I skip?**

In the Anthropic Terraform provider's `anthropic_beta_vault_credential` resource, token refresh is configured in the `auth.mcp_oauth.refresh` block. Four arguments are required: `client_id`, `refresh_token_wo`, `token_endpoint` and `token_endpoint_auth`. Three are optional: `refresh_token_wo_version`, `resource` and `scope`. The placeholder example below sets the four required arguments and one optional one.

```terraform
refresh = {
  client_id                = "example-client-id"
  refresh_token_wo         = "example-refresh-token"
  refresh_token_wo_version = 1
  token_endpoint           = "https://example.com/token"
  token_endpoint_auth = {
    client_secret_basic = {
      client_secret_wo         = "example-client-secret"
      client_secret_wo_version = 1
    }
  }
}
```